Five agents, two hours and ten minutes are the numbers that bound a co-browsing session in the Zoom plugin's guide for customer support teams (anthropics/knowledge-work-plugins). No more than 5 agents join one customer's session, a token is valid for 2 hours, and 10 minutes without activity ends the session automatically. Every connection must also use HTTPS. The guide files these rules for Zoom Cobrowse under its security heading "Session Limits".